An ad agency's account lead types "use the autumn palette instead" while the campaign agent waits for approval of a media purchase. Nothing changes, and the developer wonders whether the instruction was discarded.

It may only be waiting. The agent runs on Claude Managed Agents (beta, header `managed-agents-2026-04-01`) with async tools, and its thread was idle at `requires_action` because a script's call waited on the developer's side. When the server starts to run such a thread again, an `exhausted` error from outside a model request can come. That error is a `session.error` event whose `retry_status` has the type `exhausted`.

If a call still waits at that point, the thread goes idle with `requires_action` again and the scripts stay open. The message or answer that was sent stays unread until the thread gets its next input. The interface shouldn't show the instruction as seen before then.